`owner_type` and `source` are the optional filters on List Plugin Marketplaces, the Plugins API endpoint for Claude Enterprise organizations. `owner_type` takes `organization` (the organization's marketplaces) or `user` (members' personal marketplaces). `source` takes `manual` for marketplaces whose Plugins are uploaded, or `github`, `gitlab` or `public_git` for those synchronized from a Git repository. Anthropic's own catalog, the `directory` source, is never listed.

```bash
curl "https://api.anthropic.com/v1/organizations/plugin_marketplaces?owner_type=organization&source=github" \
    -H 'anthropic-version: 2026-10-21' \
    -H "Authorization: Bearer $ANTHROPIC_API_KEY"
```